**Q: I look after our company's Team plan, and several developers use Sonnet 4.6 in Claude Code every day. I heard it was pulled in December 2026. Did we lose it?**

You did not. The December 2026 removal of Claude Sonnet 4.6 left Team and Enterprise plans alone, and Sonnet 4.6 is still available on them, Claude Code included. The plans that lost the model were different ones: Free, Pro, Max, and Ultra lost it from the model selector in Claude as of December 8, 2026, and Pro, Max, and Ultra lost it from the Claude Code model list as of December 17, 2026.